# Reference: Where Setup Answers Go in the litigation-legal Plugin

Answers given to `/cold-start-interview`, the setup skill of the litigation-legal plugin in Anthropic's claude-for-legal repository, are reused by the plugin's other skills. The table maps several inputs to the skills that depend on them.

| Captured at setup | Path | Used by | Use |
|---|---|---|---|
| Outside counsel bench: firms, lead partners, matter type, rate posture, engagement letter status | In-house, Landscape pillar | `/oc-status` | Drafts weekly status requests to those firms |
| Privilege marking rules and review mechanic (inline, queue or both) | In-house, House style pillar | `/privilege-log-review` | Applies both on every privilege-log pass |
| Legal hold template, issuance protocol, refresh cadence | In-house, House style pillar | `/legal-hold` | Issues, refreshes and releases holds using the house template |
| Typical case duration | Solo, Section S1 | Downstream skills | Helps scale effort and deadline horizons |

Some of these entries come with a request for a seed document, an existing file that Claude reads as a sample. The outside counsel question asks for outside counsel guidelines, and the legal hold question asks for the hold template. The privilege question also records the default posture on subjective calls, which is to mark and flag. Case duration sits in S1 beside caseload size, matter mix, jurisdictions (federal included, if relevant) and capacity flags.

Demand letters follow a different pattern. `/litigation-legal:demand-intake` and `/litigation-legal:demand-draft` do not inherit a demand posture from setup, because the interview omits tone, time limits, marking and signer. Those two skills ask for them on each matter. The rationale given in the skill is that the relationship, the amount and the likelihood of litigation decide such calls, and a single default for the practice tends to fit the individual letter badly.